A graduate student runs Claude Code on a lab server over SSH. When Claude crosses out a phrase in a reply, she sees pairs of tildes around the words, although her terminal can draw a line through text.

Claude Code didn't detect that ability. Undetected terminals show the literal `~~` markers instead of rendering `~~text~~` as strikethrough, and SSH without `TERM_PROGRAM` forwarded is one situation where detection fails. Setting `CLAUDE_CODE_FORCE_STRIKETHROUGH` to `1` forces strikethrough rendering in Claude's responses:

```bash
export CLAUDE_CODE_FORCE_STRIKETHROUGH=1
claude
```

She runs this on the server, in the shell that launches `claude`, and adds the `export` line to `~/.bashrc` there to keep it. The variable is meant for terminals that support strikethrough but aren't auto-detected.